**Memo: what adopting Claude for commerce would ask of our team**

*To the platform engineering leads*

We were asked whether we can sign up for Claude for commerce. We can't, because it is neither a hosted service nor a supported product. It is an open-source reference implementation that a team forks and adapts. Its code, setup instructions, and safety documentation are at github.com/anthropics/commerce-agents.

**What a fork gives us**

The blueprint defines two agents built on Claude. Customers use the shopping agent inside our app. The merchant agent serves whoever runs the store, which can mean our own operations staff or the sellers on our platform. Each agent comes as a working implementation on three runtimes: the Messages API, the Claude Agent SDK, and Claude Managed Agents. We also get runnable retail, travel, telecom, and entertainment examples, plus a Claude Code plugin that scaffolds the same design against our systems.

**What connects to what**

Each agent reaches our systems through a backend interface.

| Agent | Systems behind its backend interface |
| --- | --- |
| Shopping agent | Catalog, cart, preferences, order, policy, and fulfillment services |
| Merchant agent | Analytics, catalog, inventory, pricing, and campaign systems |

For the shopping agent this is one interface, and we implement it over our own services. None of its methods places an order or moves money, so we should not plan a payment method for it.

The merchant agent has a separate interface of its own. Its five skills show which internal teams should review the work:

1. Performance insights
2. Inventory and operations
3. Catalog and listings
4. Pricing and promotions
5. Marketing campaigns

The catalog appears in both rows of the table, so the catalog team should be consulted for either agent.